An editor at a trade magazine uses an in-house research helper that a colleague wrote in Python with Claude on Google Cloud's Vertex AI. It shows a list of pages that Claude found online, but she still opens each one and hunts for the passage behind a particular sentence in the answer.

Her colleague can fix this with data that Claude's built-in web search tool already returns. The response includes `CitationsWebSearchResultLocation`, which gives the specific text citations that support Claude's statements. This differs from `WebSearchResultBlock`, which is an individual search result with a title and URL. The result block identifies a page, while the citation supplies supporting text.

A typical way to present these is to render the citations inline, with links back to the cited pages, and to highlight the cited text so the editor sees how each statement is supported.